**`created_organization_id` is deprecated on `platform_organization_created`**

`created_organization_id` is a deprecated field of the `platform_organization_created` activity in the Claude API compliance feed (`GET /v1/compliance/activities`). It identifies the Claude Console organization that was created, with a value such as "org_01HX...". Use `created_organization_uuid` instead, which holds that organization's UUID. One caveat applies: `created_organization_uuid` is optional, and events recorded before the field existed don't have it set.